**Do I need to restart a session after changing `injection_location`?**

*An agent is mid-task in Claude Managed Agents, and I want to stop its vaulted environment-variable secret from being substituted into request bodies right now.*

No restart is needed. For a running session, the credential update takes effect on the session's next operation.

Send only the field you want to change as the `injection_location` value:

```json
{ "body": false }
```

On update, the fields merge individually, so this disables body substitution and leaves `header` as it was. Creation works differently: there, a field omitted from the object defaults to `false`. Check that `header` is currently enabled before you send this, because an update that would leave both locations disabled returns 400. After the change, any placeholder in a body is sent literally to the service.